"Our team has its own way of writing up the steps for handling an outage," an operations lead at a logistics firm told a colleague. "How would an automated responder ever know our habits?"

Those written steps are a runbook, and Anthropic's webinar "Cooking with Claude: Building an SRE Incident Response Agent" addresses her question. The webinar builds an incident response agent for site reliability engineering (SRE) with Claude Managed Agents, and it uses a Skill to teach the agent the team's runbook conventions. Here the Skill is the piece that carries the team's way of working to the agent. Two steps are involved, and the webinar lists them among its lessons: upload the Skill, then attach it to the Claude Managed Agent. For the operations lead, the Skill is where her team's conventions would go.